Lucia's integration turns sales call follow-ups into new to-do items in Zoom. She assumed that the administrator-level permission would include everything the ordinary one does, then checked the listing before relying on it.

The reference file `classic-scopes.md`, part of the Zoom plugin in Anthropic's knowledge-work-plugins repository, shows otherwise for Zoom's classic Tasks scopes. An OAuth scope is a named permission granted to an app. `tasks:write` is described as "Update or trash tasks" and is associated with two APIs, "Create a new task" and "Update task fields". `tasks:write:admin` is listed with "Update task fields" only. Because Lucia needs to create tasks, `tasks:write` is the scope whose list contains her call, even though its description does not mention creation. For editing fields on an existing task, both scopes list the API.